Access Transparency records access by Anthropic personnel to the data that it covers. After it is on, you can't turn it off, which is worth knowing before you accept the terms for Enterprise Frontier Safeguards (in beta on Claude Platform). To learn which of your organizations and workspaces have Access Transparency, ask your Anthropic account team.